**Older skills, file names, and skipped files after scanning is turned on**

An administrator who enables scanning may wonder whether every existing skill gets rewritten at once. It doesn't: anything a user saved earlier remains untouched until that user saves it once more. Even then, the names of the files are preserved, and files skipped by the scan aren't modified. These are the boundaries of the character changes, such as converted line endings and replaced curly quotes, that Claude Desktop on third-party (3P) applies as part of skill scanning.